Months after launch, a developer on a music-lesson marketplace wants to tidy the AWS account. The plan is to add a line to the bucket policy, let another tool use the KMS key, and trim a role that looks idle.

None of those edits is allowed on this bucket. It serves customer-owned storage on Amazon S3, the part of Enterprise Frontier Safeguards (EFS, in beta) on Claude Platform that keeps a workspace's Sealed Safety Data in the customer's own account. Once the bucket and the IAM roles exist, four things must stay as they are: the bucket, its bucket policy, its KMS key's policy, and the roles.

There is one exception, which is setting `ReviewExpiryDays`. If Anthropic's checks find any other change, they fail. The developer drops these resources from the cleanup list.